**`/skills`, Instructions and Output styles in the VS Code command menu**

Three entries in the Claude Code VS Code extension's command menu, opened by typing `/` in the prompt box, customize Claude Code. `/skills` changes a skill's visibility and needs extension v2.1.280 or later. **Instructions** opens or creates the CLAUDE.md files that Claude reads, from v2.1.274. **Output styles** lets you pick an output style from v2.1.257 and build a custom one from v2.1.261.